**`/output-style [style]` in Claude Code**

The Claude Code command `/output-style` does one of two things with output styles: it lists them, or it switches the session to the one you name. The style name is an optional argument, as in this example, which selects the `concise` style:

```
/output-style concise
```

The command requires Claude Code v2.1.269 or later, and like every Claude Code command it is recognized only at the start of your message.